Enterprise Frontier Safeguards (EFS), once turned on for a new or existing Claude Platform workspace, makes that workspace refuse some features. Claude Managed Agents is one example: new sessions are refused, and sessions that already exist stop accepting new messages. Batches depend on the organization. If it has Legacy Zero Data Retention (ZDR), the workspace refuses new batches as well.